**How to set up the Daily brief agent**

These steps install the Daily brief quickstart from the anthropics/claude-quickstarts repository (`managed-agents/daily-brief`). Install the `ant` CLI, version 2.0 or later, and `jq` before starting. There is no server to launch, because the project is a scheduled deployment on Claude Managed Agents and not an app.

Follow the steps in this order:

1. Create the Slack app with the one-click "Create the Slack app" link in README.md and collect its bot token. That link is the file `slack/manifest.yaml` in URL-encoded form, so anyone who edits the manifest has to regenerate the link with the one-liner kept in the HTML comment just above it and paste the result in.
2. Obtain a read-only GitHub token.
3. Fill in `.env`.
4. Run `agents/setup.sh`.
5. Write `preferences.md`, then run `scripts/seed-preferences.sh`.
6. Run `scripts/run.sh` to try the agent.
7. Unpause the deployment.

Step 4 does work that `ant apply` leaves undone. A vault is the resource that holds credentials, and `ant apply` manages only the vault container, never what is inside it. The setup script therefore adds the two credentials itself with `ant beta:vaults:credentials create`. It also copies the vault's ID into `vault_ids` in `deployment.md`, since a deployment accepts vault IDs and not a reference to a file.

The same script pauses the deployment when it creates it. Leave it paused until testing is over, as manual runs still work in that state. After testing, `scripts/reset-state.sh` empties the state store, and `scripts/teardown.sh` deletes all six resources.